**Porting note: EFS retirement fields when a Java or PHP tool moves to C# or Go**

Suppose an internal reporting tool lists the Cloud KMS keys and Cloud Storage buckets that Enterprise Frontier Safeguards (EFS, in beta) has stopped using on Google Cloud's Agent Platform. The tool retrieves a project's data controls, and a rewrite in another SDK language has to change three field names.

| Meaning | API name | Java and PHP SDKs | C# and Go SDKs |
|---|---|---|---|
| Keys no longer used for new data | `retired_keys` | `retiredKeys` | `RetiredKeys` |
| Buckets no longer used for new data | `retired_buckets` | `retiredBuckets` | `RetiredBuckets` |
| Time until which the resource is kept | `expires_at` | `expiresAt` | `ExpiresAt` |

A port between Java and PHP leaves these three names alone, and so does a port between C# and Go. Crossing from the first pair to the second turns the lowercase first letter into a capital.

The meaning of the fields is the same in every language. A replaced key or bucket enters its retired list only after EFS has stopped using it for new data, so the report should not treat an absent entry as permission to delete. Once the entry exists, its expiry time tells the customer how long the resource must be kept.

The destination of the call also stays fixed. The data controls API is a beta API on the Claude API, even though the model traffic runs on Agent Platform. Setting keys and buckets with it requires a Claude Console organization that isn't managed through a cloud provider, proof of project ownership and Anthropic's approval.